Scan status controls whether a custom Agent Skill can be used once a Claude Enterprise organization has **Plugin security scanning** turned on for claude.ai and Claude Cowork:

- Scan not yet completed: the Skill is blocked.
- Scan failed: the Skill is blocked.
- Passed with a warning: the Skill remains usable and sits behind a caution notice.

An override exists for some of the failed Skills. Organization owners can allow them, as can members whose custom role can manage **Libraries**.